Following up by text message is possible from within Claude: when the user is ready, an SMS can be sent through RingCentral with the help of the RingCentral Phone plugin. This sending ability comes in addition to the plugin's retrieval of information from the user's account. The tool list on the RingCentral Phone marketplace page includes `message_store_create_smsmessage`.